"Source code", "object code" and "Standard Interface" are defined under the heading "1. Source Code." of the GNU General Public License version 3. Source code is the preferred form of a work for making modifications to it, and object code is any non-source form. A Standard Interface is either an official standard defined by a recognized standards body or, for interfaces specified for a particular programming language, one that is widely used among developers working in that language.